On a remote IT help desk, customers showing their screens keep jumping between windows of different sizes. The engineer behind the support tool wants the agent's view to react, and also to notice when the rules about who may present change.

The Zoom Video SDK for Web emits three events for this, in addition to `active-share-change`, which marks sharing starting or stopping. The partner-built Zoom plugin in Anthropic's knowledge-work-plugins repository shows them. `share-content-change` fires when shared content changes, for example when the user switches windows, and carries `payload.userId`. `share-content-dimension-change` carries `payload.width` and `payload.height`, which help with resizing the container. `share-privilege-change` carries `payload.privilege`.

```javascript
client.on('share-content-change', (payload) => {
  console.log('Share content changed for user:', payload.userId);
});
client.on('share-content-dimension-change', (payload) => {
  console.log('Share dimension:', payload.width, 'x', payload.height);
});
client.on('share-privilege-change', (payload) => {
  console.log('Share privilege:', payload.privilege);
});
```